**Q: Once integration-management finishes `--init`, I figured the next move is straight to a status report. Is that how it goes?**

Not quite, because contracts come first. After `--init`, the integration-management skill in the corporate-legal plugin of Anthropic's claude-for-legal repository shows a summary with the close date, the Required Consents deadline, the rep survival expiry and three counts: workplan items, Required Consents (from the purchase agreement schedule) and Desired Consents (from diligence, with no purchase agreement deadline). The summary also reports contract assignment as not yet imported, so its suggested next step is:

```
/corporate-legal:integration-management --contracts
```

That imports the contract list. Running `--report` afterward gives the first status summary.